To check who holds GitHub organization membership and triage rights in the Model Context Protocol (MCP) project, look at the member lists in the access repository at https://github.com/modelcontextprotocol/access, which are the only published roster. People on those lists are expected to answer issues and pull requests assigned to them, to abide by the Code of Conduct, and to help newcomers get started when they are able. Their role on the Contributor Ladder is Member.